# Questions and answers: two layers of delegation on the research desk

The research-desk workshop for Claude Managed Agents, in Anthropic's cwc-workshops repository, splits work at two levels. Filing analysts delegate to specialists, and the app's server spreads tickers across analysts.

**What is a sub-agent in this design?**
It is an ordinary agent that appears on another agent's list. TODO(workshop-3) in `src/lib/provision.ts` gives the filing analyst a multiagent coordinator roster containing the two specialists and `{ type: "self" }`, and it attaches the edgartools skill. The workshop says that this listing is all a "sub-agent" is.

**Where can the specialists be seen working?**
Analyze a ticker from the Scorecards tab and open the session in the Claude Console. The specialists show up as threads. The same session displays the outcome kickoff, the grader's `span.outcome_evaluation_*` events, and the agent writing `scorecard.json` and a memory note. For NVDA the note is filed under `/companies/NVDA/`.

**How do several tickers get analyzed?**
That job belongs to server code. `analyzeMany` in `src/lib/analysis.ts` is a bounded fan-out, built as a small pool of workers that call `analyzeTicker`.

**Does a participant have to write `analyzeMany`?**
No. It comes implemented, because the Scorecards tab depends on it from Act 3 onward, and the handler for the head of research's `dispatch_analysts` tool uses it as well. The developer chooses the concurrency ceiling.

**Which file controls which layer?**
The specialists an analyst coordinates are listed in the roster in `src/lib/provision.ts`. The limit on the worker pool applies to the fan-out in `src/lib/analysis.ts`.